The first argument to the Go SDK's beta tool runner for the Claude API is a `[]anthropic.BetaTool`, so tools from an MCP server must arrive in that form. Range over what the open session lists, append each converted tool, then build the runner with the request settings in `params`. The conversion function, from `github.com/anthropics/anthropic-sdk-go/v2/mcp`, is `mcp.NewBetaTool`:

```go
var tools []anthropic.BetaTool
for mcpTool, err := range session.Tools(ctx, nil) {
    if err != nil { log.Fatal(err) }
    tool, err := mcp.NewBetaTool(mcpTool, session)
    if err != nil { log.Fatal(err) }
    tools = append(tools, tool)
}
runner := client.Beta.Messages.NewToolRunner(tools, anthropic.BetaToolRunnerParams{BetaMessageNewParams: params, MaxIterations: 5})
```